**Approvals, rules, and hooks after your server takes over fetching**

Permission rules and hooks that Claude Code applies to `WebFetch` keep working in Claude Desktop on third-party (3P) when your own MCP server fetches the pages through `replacesBuiltinTools`. So do the per-user Web Fetch setting and any `WebFetch` entry in `builtinToolPolicy`. A hook written for your tool's name, such as `fetch_page`, is not run by Claude Code. You can also require a prompt or shut Web Fetch off from the server's entry: give your tool the value `"ask"` or `"blocked"`, respectively, in `toolPolicy`.